Once a first Claude Code cloud session has run on an organization's own host, three areas still need attention: hardening security, configuring which outbound network traffic is allowed, and giving runners (the programs that execute sessions) credentials for the git host. Teams that deploy with Kubernetes or Compose can begin from the recipes in the Claude Code documentation. This work is what deploying a self-hosted environment to production consists of. The feature is a public beta, available to Team and Enterprise plans and disabled by default.